The policy-starter skill from the ai-governance-legal plugin in Anthropic's claude-for-legal repository has a rule for organizations operating in several jurisdictions. Claude is to use every applicable set of model AI policy sources and note where they diverge. The skill gives three examples of such divergence: the EU requires human oversight documentation that the US doesn't, Australia focuses on voluntary ethics frameworks, and Singapore focuses on sectoral regulation.